**Q: To ship a fix to our custom Claude Desktop extension, I've been planning to delete it and upload it again with "v2" in the name. Is there a cleaner way?**

Yes, and renaming it would backfire. Changing the `name` value in `manifest.json` creates a new custom desktop extension instead of a new version. A previously installed custom extension can be updated without removing and reinstalling it. Increment the `version` field in `manifest.json` from the currently uploaded version and leave `name` unchanged. Then go to the custom upload pane (custom extensions are uploaded via Organization settings > Connectors > Desktop), select "Upload new version" from the kebab menu, and upload the new `.mcpb` file. These allowlist tools are for Owners and Primary Owners of Team and Enterprise plans.